Diego keeps hand-written TypeScript types for a small Model Context Protocol (MCP) client used by a property management office. His type for a tool's argument schema lists only three keys, so it has no place for a `oneOf` that one server's tool declares.

His type mirrors the older MCP definition of `inputSchema`, the JSON Schema for a tool's arguments:

```typescript
inputSchema: {
  type: "object";
  properties?: { [key: string]: object };
  required?: string[];
};
```

MCP proposal SEP-2106 (created 2026-01-06, status Final) replaces it with this definition:

```typescript
inputSchema: {
  $schema?: string;
  type: "object";
  [key: string]: unknown;
};
```

The new shape keeps `type: "object"`, adds an optional `$schema` string, and admits any other key, which covers `oneOf` and other JSON Schema 2020-12 keywords. Diego updates his type accordingly. He also checks the current MCP specification and changelog, since SEP-2106 does not reflect changes made after finalization.